**`stddev` in an Agent Skill's `benchmark.json`**

`stddev` is the standard deviation reported next to each `mean` in `benchmark.json`, the summary file of an Agent Skill eval iteration:

```json
"pass_rate": { "mean": 0.83, "stddev": 0.06 }
```

It is only meaningful with multiple runs per eval. In early iterations with just 2-3 test cases and single runs, focus on the raw pass counts and on the `delta`, the difference between with-skill and without-skill results. The statistical measures become useful as the test set expands and each eval is run multiple times.